**Is there something from Anthropic that helps me build my own Cowork plugin without starting from a blank folder?**

Yes. The create-cowork-plugin skill does this. It is part of the cowork-plugin-management plugin in Anthropic's GitHub repository anthropics/knowledge-work-plugins. The skill has Claude guide you through building a new plugin from scratch by conversation in a Cowork session, and at the end you receive a ready-to-install `.plugin` file. One condition applies: the skill requires the Cowork desktop app environment with access to the outputs directory, because that directory is where the finished `.plugin` file is delivered.